Kenji coordinates volunteers for a food bank and wants to know what a generated daily update will look like before he shares one with the other organizers. The `standup` command in the partner-built Slack plugin (anthropics/knowledge-work-plugins) gives Claude a fixed layout: a heading with the user's display name and today's date, followed by three bulleted sections.

```
*Standup for <display name> — <today's date>*

*Done:*
- Item 1
- Item 2

*Doing:*
- Item 1

*Blockers:*
- None / Item 1
```

The display name comes from `slack_read_user_profile`, and the items come from Kenji's recent Slack messages. On a day when nothing is holding him up, the `*Blockers:*` section can simply read "None".